# Incident write-up: a cost report broken by tag spelling

**Scope.** A weekly script reads the Usage and Cost Analytics API's reports by project and project tag, a beta feature that uses the header `analytics-usage-cost-2026-08-24`. After a refactor, three of its outputs were wrong. The tag names below are the team's own.

**Symptom 1: an empty table.** The filter for the value `Marketing` had been lowercased to `marketing`. Tag values are case-sensitive, so nothing matched. The team also ruled out the other cause of an empty result, which is a value placed on a tag key that the organization never created.

**Symptom 2: a table with everything.** A second filter used an empty entry, and its tag key contained a typo. An empty entry on a tag key that the organization hasn't created matches all usage, so the table showed the entire organization's spend.

**Symptom 3: a blank column.** The report on chat and session tags showed a `null` `tags.claude_apps` value on every row. Three checks apply to that case:

1. The request groups by `tags.claude_apps[<key>]`.
2. The code reads the value from `claude_apps` with the tag key spelled as it's stored.
3. The tag is allowed on chats and sessions.

The second check failed, because the refactor had changed the spelling used for the lookup.

**Follow-up finding.** With the column restored, a few values began with `anthropic:unknown`. That text means a member's Claude app sent a value matching none of the tag's values. The team filtered by the text shown in the row and grouped by `actor` instead of the tag, which identified the people to ask for the correct value.